Autocomplete in the editor offered `vault_ids` on the session update call, so the developer of a freelancer invoicing assistant used it to hand over accounting credentials to a conversation already under way. The API answered "Not yet supported".

In Claude Managed Agents, vault IDs are a session's references to MCP credentials, and `vault_ids` is create-only. The update parameter exists in the SDK, which explains the suggestion, but the API rejects it. Vaults have to be attached when the session is created.

The invoicing flow therefore needs a different order: have the vault ready first, then pass `vault_ids` while creating the session. An existing session that began without the vault cannot gain it later, so that freelancer needs a new session. This differs from `agent.tools` and `agent.mcp_servers`, which `sessions.update()` can replace on an `idle` session.